**Q: I'm fairly new to all this and contribute now and then to a project I love. How would we get it signed up for Anthropic's OSS Scanner?**

Enrollment happens on GitHub, through a pull request to the OSS Scanner repository. The people who enroll a project are its core maintainers, so as an occasional contributor you would bring the idea to them. The project also has to be eligible: eligibility is decided case by case, for projects with a critical impact on infrastructure and user security. OSS Scanner, which Anthropic announced as available on Oct 8, 2026, is opt-in, and projects that join are scanned regularly and in depth by Anthropic's strongest models without paying anything.